**Reading a single eligibility list version**

A platform that needs one particular version of an eligibility list, the set of organizations Anthropic has found to meet one policy's definition, sends a GET request to `/v1/user_profiles/eligibility_lists/{eligibility_list_id}` on the Claude API. The caller must be a platform with Anthropic's approval for this purpose, because no other caller is permitted. Each call reads one version, chosen by its ID. This beta operation is named Get Eligibility List.